Native installs of Claude Code follow a new rule introduced in version 2.1.353, which takes effect from January 6, 2027. When a release channel moves back to a release before 2.1.353, a native install stays on the version it has. The older release can still be installed explicitly:

```bash
claude install <version>
```